**Practice set: does the prompt cache survive?**

Each exercise describes two consecutive Claude API requests that use prompt caching and thinking. Decide what happens to the cached tools and system prompt, and to the cached messages.

**1. The second request has a different `budget_tokens`.** Messages miss. Tools and system prompt can miss too, depending on the model. A different `thinking.type` gives the same result.

**2. On Claude Opus 5, top-level effort is changed.** Tools, system prompt and messages can all miss. The answer is identical for Claude Sonnet 5, Claude Fable 5, Claude Mythos 5 and earlier models.

**3. The same change is made on a model outside that group.** Tools and system prompt are kept, and messages can miss.

**4. Per-message effort is appended.** Everything is kept. The other changes with this outcome are a new `display` setting, a value set to its default, and guidance added to the latest user message.

**5. A thinking block midway through the history is cleared.** Tools and system prompt are kept, and messages miss from that block onward. A dropped block behaves the same way. With interleaved thinking, where blocks fall between tool calls, a strip or a drop can take more of the cache with it.

**6. A developer wants `cache_control` on a thinking block to protect it.** That field isn't allowed on a thinking block. The block is cached only as content ahead of a later breakpoint. In a tool loop, that caching happens when the request holding the tool results is sent, and it covers the history's thinking blocks.